`claude_chat_ids` and `message_ids` are two fields of the chat file metadata returned by the Claude Compliance API:

```
claude_chat_ids: array of string
message_ids: array of string
```

The first lists the chats that the file is attached to, and the second lists the IDs of the chat messages it is attached to. Both are arrays because a file can be referenced by multiple messages, and those messages can belong to multiple chats.